Consider a parent organization that verifies the Access Transparency transparency logs of six enrolled children using Anthropic's Compliance API, where the log is in beta. To demand proof later that each log only grew, the parent needs an earlier signed commitment to compare against, and one commitment cannot serve all six, since the six logs hold separate histories. The parent therefore stores six such records, one for each child's log. Each of these records is that child's saved checkpoint.